Claude Academy's instruction mirrors the way Anthropic educates its own employees. Anthropic says the journey to AI fluency begins on an employee's first day. During onboarding, all employees are taught the 4D AI Fluency Framework, best practices on managing what agents know, and how fast the AI exponential moves. They practice making intentional decisions about which tasks AI should do and which they should do themselves. They also learn the mistakes AI tends to make, so that they can review AI-generated work more effectively.